Blocking or allowing Claude Code in the Claude Desktop app for a whole Team or Enterprise organization takes one switch, named **Desktop**. Two more switches, named after their features, turn cloud sessions and Remote Control on or off. To remove the iOS Simulator pane along with Claude's simulator tools, an administrator uses **Mobile simulators**, if that toggle is shown. All of them are found in the admin settings console at https://claude.ai/admin-settings/claude-code.